**Phrases that call up stock screening**

A user who writes "pitch me something" or asks "what looks interesting" is using a listed trigger phrase, and so is one who says "find ideas", "new ideas", "screen for", "stock screen" or "idea generation". All seven point to the same work: hunting for fresh investment ideas, running screens or sweeping a theme for companies that benefit. In the anthropics/financial-services repository, the skill written to respond to them is idea-generation.